**Q: We're about to roll out an AI assistant and I'm worried nobody will touch it. I heard NBIM just made its Claude training optional and let people find their own way. True?**

That's mistaken: the training was mandatory. Norwegian Bank Investment Management (NBIM), which manages Norway's sovereign wealth fund, required all staff to complete 30-minute training modules that it developed with Anthropic. The volunteer element was a separate measure. NBIM set up an AI ambassador network of 20 volunteers who drove adoption across departments. Anthropic's financial services guide to building autonomous AI agents lists both the required modules and the ambassador network as parts of NBIM's implementation, which put Claude for Enterprise in the hands of all 700 employees.